**Making a Claude Tag Bundle usable across a whole Slack workspace**

An organization that wants one Claude Tag Bundle (a set of Plugins, repositories, credentials and domains) available in every channel of a Slack workspace can attach it to the workspace itself. That attachment covers the workspace and all of its channels. The same call also accepts a Slack channel as the place to attach. In the beta Claude Tag organization API, the call is a POST to `/v1/organizations/claude_tag/bundles/{bundle_id}/targets`, named Attach Bundle.